A two-person team runs a pet adoption board, where descriptions and comments are reviewed once a day. Their budget is small. They have written a prompt holding the day's posts and the unsafe content categories, and now need to pick a model and send it.

For moderating many messages in one Claude API call, the batch moderation example uses the Haiku model `claude-haiku-4-5-20251001` for lower costs. With the Python SDK, where `client` is the API client and `assessment_prompt` is the string containing the messages, categories and JSON format instructions:

```python
response = client.messages.create(
    model="claude-haiku-4-5-20251001",  # Using the Haiku model for lower costs
    max_tokens=2048,  # Increased token limit to handle batches
    messages=[{"role": "user", "content": assessment_prompt}],
)
```

The whole prompt is the content of one user message, and `max_tokens` is set to 2048 to handle a batch. Batching itself also reduces costs when real-time moderation isn't necessary.